From the earliest stages of designing an agentic system, one built around AI agents, security architecture should be part of the design itself. That recommendation is the fourth and last of four areas singled out for immediate attention as organizations set their 2026 priorities. It comes from Anthropic's 2026 Agentic Coding Trends Report, alongside multi-agent coordination, human-agent oversight and extending agentic coding beyond engineering.